A CI job that asserts on a single JSON blob from a Model Context Protocol (MCP) server needs no state between runs: connect, execute one `--method`, disconnect. The client for that job is `mcp-inspector --cli`. Exploring a server, giving an agent tool access, or working through tasks, subscriptions or elicitation over one session needs a connection that outlives each command. For that work the `@modelcontextprotocol/inspector` package offers the experimental `mcpdo`, whose named connections are held by a daemon.